**Once Claude Cowork gets going on a long job, am I locked out until it finishes, or can I watch and change direction?**

You aren't locked out. Progress indicators show what Claude is doing at each step, and Claude surfaces its reasoning and approach so you can follow along. You can jump in mid-task to course-correct or add direction. You can also open the same Cowork session on another surface, such as your phone, to monitor progress, answer Claude's questions, or redirect the work. On complex tasks Claude may coordinate multiple sub-agents working at once. Tasks can run for extended periods, so stepping away and returning when Claude finishes is fine too.